Opening a text editor as root and pasting the token into a file was a museum developer's first idea for updating the Docker Compose host that connects Claude to the collections database. Correcting a Claude Enterprise MCP tunnel's ID has a set command for this, which also gives the file mode `0400` and owner and group `65532`.

It is needed only where the install's connect token isn't on the correct tunnel's page, and an Owner provides the new token. From the deployment directory, the developer runs:

```bash
(
  sudo -v && printf 'Connect token: ' && read -rs TOKEN; echo
  [ -n "$TOKEN" ] && printf %s "$TOKEN" |
    sudo install -m 0400 -o 65532 -g 65532 /dev/stdin data/connect-token &&
    sudo ls -l data/connect-token
)
```

The listing of `data/connect-token` should show the current time and a size above zero. An added host runs this only when a later deployment step calls for it.